Not every diligence finding threatens a deal. Some are fixable problems: a consent the parties will probably get, open source that has to be remediated, or a risk that workers are classified wrongly. Others simply match the representations ("reps") and need nothing further than the rep. The first group is rated Yellow and the second Green, "noted for file," when a team's scheme is red/yellow/green. Those definitions belong to the severity calibration in `diligence-issue-extraction`, a skill in Anthropic's claude-for-legal corporate-legal plugin.